**A migration checklist for workers moving to Anthropic's AWS platform**

Three things need review when a self-hosted sandbox setup, a beta feature, moves to Claude Platform on AWS. Any call that lists work through `GET /v1/environments/{id}/work` has to go, since that endpoint alone among the work endpoints is unsupported. Any session on a self-hosted environment that expects a memory store will be unable to attach one. Finally, a Console environment key must be replaced, because the worker signs in there with IAM/SigV4 or an AWS-Console API key plus `AnthropicSelfHostedEnvironmentAccess`.